A brand designer began studying AI with one nagging worry about what it would mean for his craft. Now that he has drafted rules for his own use of it, he cannot say whether the worry was dealt with or just forgotten.

The "Putting It All Together" lesson of Claude Academy's AI Fluency for Creative Work course addresses this in its reflection. It sends him back to his Starting Position Snapshot, which holds his starting stance and a named concern. He notes what has changed in his stance and what stayed the same. He then holds his personal AI use policy, his written decisions about AI in his practice, against the named concern and judges which of three things it did: answered the concern, managed it, or drew a line for it.